**Pairing session: two engineers and a Managed Agents bot**

Noor had built a Rust bot on Claude Managed Agents, using the SDK's beta methods, and asked Ilya to look at it.

**Noor:** When the agent calls my custom tool that builds a project, nothing else prints until the build finishes.

**Ilya:** Where does the tool run?

**Noor:** In the match arm, right after `stream.try_next()` gives me the event.

**Ilya:** Then your loop answers a single call at a time. The same happens while it waits on an approval. Put slow tools and approvals into `tokio::spawn`, or `spawn_blocking` if the code blocks, and the loop keeps reading. What do you do when the stream drops before the turn is over?

**Noor:** I haven't handled that yet.

**Ilya:** A lossless reconnect takes three actions. You already have this handle:

```rust
let events = client.beta().sessions().events();
```

Call `events.stream(&session.id)` again, read the history through `events.list(&session.id).auto_pager()`, and pass over every event ID you have dealt with.

**Noor:** The bot doesn't track which ones those are.

**Ilya:** It needs to. The history includes events from before the drop, which you processed once already. Without a record of handled IDs you can't tell them from the ones you missed, and you could start that build twice.

**Noor:** There is also an endpoint for Managed Agents webhooks. I was about to write the signature check by hand.

**Ilya:** The SDK has one. `client.beta().webhooks().verify(&body, &headers)?` takes the raw request body along with the request headers, and it checks the timestamp of the delivery as well as the signature.